`details.plugin_id` and `details.plugin_version_id` guide the next upload after a `registration_pending` error (files stored, skill registration unfinished) in the Claude Plugins API. When Create a plugin returned the error, the plugin already exists: upload the files as a version of `details.plugin_id`, because resending the create yields `409 plugin_name_taken`. When Create a version returned it, the version was stored as `details.plugin_version_id`: send the same request again, after waiting for `retry-after` if the response includes that header.